**`message` entries in `usage.iterations`**

An entry with `type: "message"` in the `usage.iterations` list of Claude's beta Messages API records token usage for one model sampling iteration, such as one turn of a server-side tool use loop. These entries serve two purposes. The last `message` entry lets you calculate the context window size, and the series of them shows how tokens accumulate as a server-side tool use loop proceeds. Each one reports its own `input_tokens`, `output_tokens`, `cache_creation_input_tokens` and `cache_read_input_tokens`.